A developer mapping data handling statuses to Claude API paths needs to know where the stored-file statuses land. Neither HIPAA eligibility nor zero data retention (ZDR) eligibility extends to the feature that keeps uploads for reuse by `file_id`, and its files persist until explicit deletion or a configured expiration. One applicable endpoint is given for both statuses. It is `/v1/files`, which belongs to the Files API.